Duplicate bouquets are going out from a flower-delivery service. After each network drop, its client rereads old agent events and books a courier as soon as it meets a request, even one that was answered hours ago or is still being handled.

The TypeScript reference custom tool loop for Claude Managed Agents prevents both mistakes through when it calls `updateTasks()`, the function that starts and aborts work for tool calls. During a history replay it only records events, then calls `updateTasks()` once at the end. A call that later history already closed therefore never starts. On the live stream, `updateTasks()` runs after every event.

Work in progress is protected too. The `tasks` map of started steps is not cleared on reconnect, so a step that is still needed and already has a task is skipped:

```typescript
if (tasks.has(key)) continue;
```